Reading page four of a distribution agreement, a contracts manager at a cosmetics brand spots a promise to cover the other party's losses with no ceiling and is ready to mark it as a deal-breaker. A colleague suggests finishing the document first.

The review-contract skill, part of the Legal Productivity Plugin in Anthropic's anthropics/knowledge-work-plugins repository, takes the colleague's side. It has Claude read the entire contract before flagging issues, because clauses interact with each other. Its own example fits this case: an uncapped indemnity (an obligation to compensate the other party with no maximum amount) may be partially mitigated by a broad limitation of liability elsewhere in the contract. The wording is "partially mitigated", so the alarming clause may still matter, but its weight can only be judged once the rest has been read.